Anthropic's On-Call Kit (anthropics/oncall-kit) is the kit behind the blog post at claude.com/blog/ai-ci-cd-on-call, which covers building a CI on-call with Claude. It contains the playbooks, the templates and a guided setup that drafts those playbooks from a team's own incident history. The kit defines a **skill** as a markdown instruction file that tells Claude how to do one job, such as triaging an alert or writing a handoff. Teams review and change skills like code.